# Decision guide: direct tool calls or programmatic tool calling?

The Claude API offers two ways to run a job that needs many tool calls. In a direct loop, the model is sampled again after each round of calls and reads every result in full. With programmatic tool calling, the model writes one script that makes the calls from a code execution container and then reads just the script's printed output.

**Choose programmatic tool calling when:**
- The job ends in a sum, a filter or a count, which code does better than the model.
- There are many calls or large results. Under direct calls, a paginated tool forces the model to request the pages one by one and total each row itself.

**Stay with direct calls when:**
- The model must read each result before choosing its next call.
- The job makes only a few calls with small results. Starting the container and writing the script are a fixed overhead, and each scripted call still travels to your code and back.

**Evidence on both sides.** Anthropic's November 2026 latency cookbook summed a year of Texas insurance payouts, 20 rows per page, with Opus 5.5 at medium effort. Direct calls needed 46.8 seconds and 5,262 output tokens. The script needed 36.0 seconds and 816, roughly 4,400 fewer, and each run gave the right answer. The same cookbook excluded the technique from its final sweep of configurations, because its insurance desk agent's tasks involved few calls and small results.

**Switching over.** The request's tool list gains the code execution tool, and the custom tool definition (`LIST_CLAIMS` in this Python example) gains `allowed_callers`:

```python
tools = [
    {"type": "code_execution_20260120", "name": "code_execution"},
    LIST_CLAIMS | {"allowed_callers": ["code_execution_20260120"]},
]
```